# Network troubleshooting for Claude Desktop on a restricted network

**Cowork stopped getting Ubuntu package updates.**
Since v19.9903.0 (2026-12-10, bundled Claude Code 2.1.341), Cowork has fetched them over HTTPS. If Cowork reaches Ubuntu's servers through a firewall, allow HTTPS to `archive.ubuntu.com` and `security.ubuntu.com`. Arm computers also need `ports.ubuntu.com`.

The remaining entries apply to third-party (3P) deployments.

**An MCP server's interactive page doesn't load its content in Code.**
These pages came to Code sessions in v19.9903.0. A page can load from the websites that it names if `coworkEgressAllowedHosts` allows them, so compare those sites with that setting.

**Code Mode isn't available.**
The experimental Code Mode, added in v19.9903.0 to installs that an organization manages, has conditions: the person turns it on in `settings.json`, `coworkEgressAllowedHosts` is `*`, and the organization limits neither folders nor built-in tools. A `REPL` entry in `disabledBuiltinTools` keeps it off deliberately.

**Claude can't open an allowed site in the built-in browser.**
Look for the site in `builtinBrowserBlockedDomains`. From v19.9903.0, that list also applied when `builtinBrowserDefaultDomainPolicy` was `block`. Remove the site from the blocked list.

**An offline install asks to be reinstalled.**
This became the expected response in v19.28495.1 (2026-12-15) for offline installs with `disableAutoUpdates` on. When a packaged file can't be installed, Claude requests a reinstall and no longer contacts Anthropic's download server.